Somewhere between the airport gate and the taxi, a sales rep's iPhone went missing. The Claude app on it was signed in, and his account has two banks connected, so balances and spending are on display there.

Those banks are linked through Personal Finance, Claude's beta on Pro, Max, and Ultra plans in the US, which runs on the web, Claude Desktop, Claude for iOS, and Claude for Android. For a lost device, the step to take is to log that device out, which he does by managing his active Claude sessions. Personal Finance can only read accounts and can't move, manage, or invest money, but it does show balances and spending on one page, and bank data used in a conversation stays in chat history until the chat is deleted.